A no-code automation builder lets each workflow step make exactly one outbound call. Its developer wants the "Ask Claude" step to return an answer even when the first model declines, and there is no place to put a second call.

Server-side fallback on the Claude API suits this constraint. When a safety classifier declines a request, the result is a refusal. With server-side fallback, the API itself retries on another model inside the one request, so the workflow step stays a single call.

The trade-offs are that the feature is in beta and that only permitted models can be named as the fallback. The answer comes from the fallback model, which might be less capable, and another model can usually, not always, answer. The step should therefore still check whether `stop_reason` is `refusal` before reading the content.